**Q: I mostly use Claude Code through VS Code. I assume MCP tasks work there just as in the terminal, with any MCP server?**

Neither part holds, going by the Nov 6, 2026 announcement. MCP tasks, which let Claude Code move a server's long-running tool call to the background, were in public beta in the Claude Code terminal only. VS Code and the desktop app did not have them yet. The server also has to meet two requirements: it must support tasks, and it must be connected on protocol revision 2026-07-28.